Nine kinds of investment firm receive their own starting points for Claude in one Anthropic table. The first five are fundamental long/short and multi-manager firms, quantitative and systematic firms, market making and high-frequency trading firms, digital assets, and event contracts. Private equity, private credit, venture and growth, and wealth management and financial advisors complete the list. The table appears on the "Key implementations by strategy" page of the guide "The AI Investment Firm."